`revoked_connection_ids`, a field of the revocation response, comes back with no entries for a Claude sign-in that left out the `offline_access` scope. Such a sign-in never creates a sign-in connection between the person and the app, so there is no connection to end. Sending its access token in the revocation request ends that single token. Signing in with Claude is a Beta Service, and these details can change during the beta.